The Claude Cookbook summarization recipe (https://platform.claude.com/cookbook/capabilities-summarization-guide) contains a dedicated part on summary indexed documents, with further details and a code-based example. That technique is an advanced retrieval-augmented generation (RAG) approach in which Claude summarizes each document and ranks the summaries against a query. The same recipe also presents a fully implemented example of using Claude to summarize contracts.